**Q: Getting `not_found` when I paste a Claude Academy link into Claude. Sometimes `invalid_path`. What format does it want?**

The Claude Academy connector reads an item using the path of the link you give. That can be a path on academy.claude.com, such as `/tutorials/…`, `/courses/…`, or `/use-cases/…`, or the full URL starting with `https://`. This one is a valid full URL:

```
https://academy.claude.com/tutorials/creating-your-first-skill
```

A typo gives `not_found`. For either error, check the link carefully. If you can't spot the problem, have Claude search Academy first and then use the URL from one of the results.